An administrator of a third-party (3P) Claude Desktop deployment may want Code sessions to read nothing beyond the session folder and `allowedWorkspaceFolders`. Since v1.46388.1, released 2026-09-04, one key has done this. It makes file tools turn down reads outside those locations, and it has a side effect to plan for: shell commands running in the sandbox can no longer get at the home directory. The key is `blockReadsOutsideWorkingDirectories`.